Inputs synthesized from the codebase are candidates that `/claude-api build-eval` generates after reading a Claude app's system prompt, tool descriptions, and any docs or tests. The workflow makes clear to the user that this is the lowest-fidelity option. It also has a prerequisite: the user first supplies three to five real examples and one sentence on what makes a case hard in the domain. Generation then produces variations of those examples instead of inventing cases from the prompt alone.